A computational chemist reviewing a colleague's design panel notices that the target chain in every prediction is shorter than the full protein she knows. She asks which stretch was used and whether it was the same for every candidate.

In the Binder Gauntlet sample from Anthropic's life-sciences repository, the design construct (the piece of the target that binders are designed against) is residues 18–132 of human PD-L1, UniProt accession Q9NZQ7. That slice is the IgV domain, 115 residues long, which carries the face that the receptor PD-1 engages. The script `fetch-sample.sh` downloads the full-length sequence to `target/Q9NZQ7.fasta` and writes the 18–132 slice to `target/construct.fasta`. It is the chain that every candidate binder is refolded against, so she can confirm the boundaries by opening that file.